# How to Run the Guided Demo in the Claude Agent SDK Workshop

The guided demo in the anthropics/agent-sdk-workshop repository teaches the Python Claude Agent SDK (claude-agent-sdk-python). Setup is designed to produce first output in under 2 minutes.

**1. Install.** Clone the repository and run `pip install`.

**2. Add your key.** Copy the example environment file, then paste your API key into the new `.env` file.

```bash
cp .env.example .env
```

**3. Start the demo.**

```bash
./workshop demo
```

**4. Flip one toggle at a time.** The demo in `01-guided-demo/` is one agent with three boolean toggles. Change a single toggle, run again and compare the result with the previous one. All four stages ask for the same company briefing, so you watch one answer improve rather than four unrelated examples.

**5. Read `build_options()`.** Open `01-guided-demo/agent.py` and read this function from top to bottom. Each of its blocks shows exactly which field of `ClaudeAgentOptions`, the SDK's agent options object, gets populated when a capability is enabled. The workshop treats this function as its central lesson.

**6. Study the two comparison tables.** Newcomers to the SDK tend to confuse two pairs of concepts. The Stage 2 table compares the main agent with a sub-agent by who defines it, who invokes it and whose context window it uses. The Stage 3 table compares a tool with a hook by who triggers it, whether the model is aware of it and what it is for.